Three tools appear under the "Tools" heading of a Claude marketplace listing aimed at researching user interface (UI) and user experience (UX) design ideas:

```
search_flows
search_screens
search_sections
```

The names differ only in their final word: flows, screens or sections. All three belong to the Mobbin connector, which connects Claude with the Mobbin design reference platform.